An IT specialist at a law school is asked where the clinic's records of client calls and emails actually live on disk, and what a brand-new record looks like.

The `/client-comms-log` skill, part of the legal-clinic plugin in Anthropic's claude-for-legal repository, keeps one Markdown file per case:

```
~/.claude/plugins/config/claude-for-legal/legal-clinic/client-comms/[case-id]/log.md
```

When a case has no log yet, the skill creates the file with this header:

```markdown
# Communications Log — [case name]

**Case ID:** [case-id]
**Client:** [name]
**Opened:** [YYYY-MM-DD]

Append-only. Most recent at top.

---
```

From then on, each new entry is prepended, placed above the older ones, so anyone opening the file sees the latest contact first. The specialist can find any case's history by substituting its case ID into the path.